At the end of each chapter, an interactive-fiction app needs the model to call `save_progress` on that turn, or the app loses the reader's place. The developer has been gluing "please save now" onto the reader's own text, since Claude Fable 5.2 returns a 400 error for forced `tool_choice` (`any` or `tool`).

When the application itself requires a call, the instruction belongs in a mid-conversation system message: a `role: "system"` entry appended after the latest `user` turn. With `tool_choice` left at `auto`, the message names the tool, says the call is required for this turn, and tells Claude to open its response with it. An example is "Calling `save_progress` is required this turn. Begin your response with that call."

Earlier turns stay unchanged, so their prompt cache hits and thinking blocks remain valid. Check that the platform supports mid-conversation system messages before relying on them.